**What's on the event object in a Claude Code mod's `ui.render` hook?**

New to mods here. My hook receives `($, e, next)` and I can't tell what `e` gives me to work with.

**Answer:** Claude Code fires `ui.render` each time it's about to draw a render site, which is a place a mod can draw, and `e` describes that drawing:

- `e.component` names the render site, such as `Pane` or `Spinner`.
- `e.surface` says which app is drawing.
- `e.props` holds the site's own data, such as `maxColumns` on `BesidePrompt`.
- `e.requestId`, for a pane, is the `id` the pane was opened with.

A pane opened with `$.ui.open({ id: 'hello-tabs' })` therefore arrives with `e.requestId` equal to `'hello-tabs'`.